**No more pasting the same reminder**

Staff at a museum begin nearly every Slack request to the assistant with the same lines: use British spelling, keep it brief. In `#exhibitions`, curators also paste a note about how to write artwork titles. Amara, the digital manager, is tired of seeing it retyped.

Claude Tag, which is Claude working in Slack channels on Team and Enterprise plans, accepts standing instructions, meaning guidance an admin sets once. They are set from `claude.ai/admin-settings/claude-tag`, on the **Channels** tab under **Claude's access**.

For every channel, Amara selects **Slack** and puts the spelling and length guidance in **Slack instructions**. For the curators, she opens the `#exhibitions` page and writes the artwork note in **Channel instructions**, which apply to that channel only. A channel's own instructions add to those it inherits, so `#exhibitions` gets both.